**I'm new to this. Claude sends back a string, so how do I pull out just the SQL and actually run it?**

Ask for the query inside tags, then split on those tags. The prompt in the Claude Cookbook guide "Text to SQL with Claude" (September 23, 2024) ends with "Provide only the SQL query in your response, enclosed within <sql> tags." The guide's Python code uses the Anthropic SDK client, with `MODEL_NAME` set to `claude-sonnet-5-5` and `DATABASE_PATH` pointing to a SQLite file:

```python
def generate_sql(prompt):
    response = client.messages.create(
        model=MODEL_NAME,
        max_tokens=1000,
        messages=[{"role": "user", "content": prompt}],
    )
    return "".join(block.text for block in response.content if block.type == "text").strip()

def run_sql(sql):
    conn = sqlite3.connect(DATABASE_PATH)
    result = pd.read_sql_query(sql, conn)
    conn.close()
    return result

result = generate_sql(prompt)
sql = result.split("<sql>")[1].split("</sql>")[0].strip()
result = run_sql(sql)
```

The two splits keep only the text between `<sql>` and `</sql>`, and `run_sql` executes it with pandas.